User filtering in the Compliance API session endpoints exists on one list only: the remote session list, which holds sessions in the cloud. It works with user IDs obtained from the List organization users endpoint. The local session list, for sessions on users' machines, has no user filter. A Claude Enterprise organization that lists sessions organization-wide has no such prerequisite to meet.